Charts rendered inline in conversation by Claude Cowork, and a connector marketplace mature enough to build on with confidence, were the two things that made Claude fit the way marketers work, according to an Anthropic customer case study. The company in that study did not build for Claude alone: it released its MCP server, which supplies its marketing data tools to AI assistants, across the major assistants. Its heaviest investment still went to Claude. That company is Supermetrics.